On Windows devices and on hosts missing the sandbox dependencies, shell commands in a Code session of Claude Desktop on third-party (3P) are not held inside the folders listed in `allowedWorkspaceFolders`. Only some commands require approval on those machines, and setting `blockReadsOutsideWorkingDirectories` conceals nothing from the shell. On machines where sandboxing is in effect, commands are unable to change most files beyond the listed roots, though reading there remains possible outside the locations that `blockReadsOutsideWorkingDirectories` hides when set. The difference arises because shell commands are confined solely by the Code sandbox.